`name` is the admin-chosen slug that identifies a federation issuer, an OIDC provider trusted for workload identity federation in the Claude API. It may contain lowercase letters, digits and hyphens, and it runs from 1 to 255 characters. Each name must be unique within the organization. Sending a name that is already taken to the beta endpoint `POST /v1/organizations/federation_issuers` returns HTTP 409.

```json
{ "issuer_url": "https://token.actions.githubusercontent.com", "name": "github-actions" }
```